An UNKNOWN row in the gap inventory of Anthropic's Claude Code Migration Kit is one whose answer stayed contested after review, yet it still receives a deterministic translation. That translation is the most conservative representation the target language offers, plus a TODO marker that can be found with grep. An implementer who hits the row ports it mechanically, and the open question survives as a searchable artifact instead of stalling the batch.